To have Claude check a design or page for WCAG 2.1 AA accessibility compliance, a user supplies a Figma URL, a URL or a description after a slash command:

```
/accessibility-review $ARGUMENTS
```

That command invokes accessibility-review, a skill that Anthropic ships as part of its Design plugin. The skill's file is `design/skills/accessibility-review/SKILL.md` in the anthropics/knowledge-work-plugins repository on GitHub, and its argument hint reads `<Figma URL, URL, or description>`.